A secondhand marketplace gets messages about everything from cracked pottery to missing bicycle parts. The developer pasted a fixed set of sample tickets into the Claude API classification prompt, but new tickets often resemble none of them, and there is no practical way to paste in enough.

Examples are the most effective way to improve ticket classification performance with Claude, yet highly variable requests make it hard to include enough of them in a single prompt. The fix is retrieval with a vector database. The developer keeps a dataset of examples, runs a similarity search for each incoming ticket, and retrieves the most relevant ones to use in that ticket's prompt. A message about cracked pottery is then classified alongside similar past tickets instead of a generic set. Anthropic's classification recipe at https://platform.claude.com/cookbook/capabilities-classification-guide outlines the approach in detail.